**Empty list or `null` in Update Bundle Repositories**

An empty list clears a Claude Tag Bundle repository list, and so does `null`; send your client's empty list. That is `[]` in general, `[]string{}` in Go, and `List.of()` in Java. The CLI takes `--repository '[]'` for the write access list and `--read-only-repository '[]'` for the read-only list. Clearing doesn't end access that a removal leaves, such as grants from other Bundles, or access that the lists never show. The Claude Tag API is in beta and available to Claude Enterprise organizations only.